**MCP tunnel CA certificate: format and extensions**

The certificate authority (CA) certificate registered for an MCP tunnel on Claude Platform (research preview) has these format and extension requirements, which matter when it is issued through your own PKI:

- It is a single PEM-encoded certificate of up to 8 kB.
- The `BasicConstraints` extension is present with `CA:TRUE` and marked critical.
- The `SubjectKeyIdentifier` extension is present.
- `KeyUsage` includes `keyCertSign`.

The tunnels setup component generates a compliant CA automatically.